After a server restart, a purchasing assistant asks a buyer to approve a supplier order that she approved minutes earlier. The developer's recovery code saw that the call was marked as needing approval and prompted again. In Claude Managed Agents (beta), reconnecting to a paused session starts from the latest `session.status_idle` event, whose `stop_reason.event_ids` lists the tool calls to answer.

The catch is that a call already approved still shows an `evaluated_permission` of `ask`, so that value does not reveal whether the approval went out. Before prompting anyone or sending another confirmation, the code should check the session's events for its own `user.tool_confirmation` for that call. In Python, the history comes from:

```python
history = client.beta.sessions.events.list(session.id)
```

If the confirmation is there, the app does not send a second one. In a session with async tools, where the agent continues while calls wait, the idle event's list can be incomplete.